**My handler waits for an idle with `requires_action` before answering tool calls. With workflows turned on, calls sit unanswered for ages. Why?**

The idle you are waiting for doesn't come while other work is going on. In Claude Managed Agents (beta), a dynamic workflow run works through many threads at once. While the run's other threads are working, the session stays `running` and sends no `session.status_idle`, even though one thread is waiting on your client. The `requires_action` idle arrives only when no thread is working.

Trigger your handler on the tool-use event itself, as it arrives on the primary thread's stream. The events to act on are `agent.tool_use`, `agent.mcp_tool_use` and `agent.custom_tool_use`.